# Troubleshooting: A Chat App's Requests Keep Growing

**Symptom.** A Python chat application sends user messages to Claude and uses no tools. Input tokens rise with every turn of a long conversation.

**Cause.** The dialogue itself fills the history. A user asks a question, Claude answers in detail, the user asks for clarification, Claude adds more, and the cycle repeats dozens or hundreds of times. With no compaction, an API call at turn 50 carries all 50 exchanges. Compaction means replacing the history with a summary so that later calls send less.

**A fix that does not apply.** The Anthropic Python SDK has a `compaction_control` parameter that compacts automatically, but it works with `tool_runner`, for agentic workflows with tools. According to a Claude Cookbook tutorial of November 24, 2025 on SDK-based compaction, a simple chat application without tools implements compaction manually on the same principles.

**Fix.** Add four steps to the chat loop:

1. Track token usage after each turn.
2. Request a summary when usage exceeds the threshold.
3. Replace the conversation history with that summary.
4. Continue the conversation from the compressed context.

The tutorial's chat example sets its threshold as a constant, kept low for demo purposes:

```python
COMPACTION_THRESHOLD = 3000
```

Its summary prompt asks for a task overview, the current state, important discoveries, next steps and context to preserve, wrapped in `<summary></summary>` tags.

**Check the model first.** With Opus 4.6, server-side compaction is recommended; it handles context management automatically without SDK-level configuration.